# Worked example: giving Claude web access in Claude Desktop on 3P

An administrator of Claude Desktop on third-party (3P) wants Claude to search the web with Brave, install packages in the sandbox, fetch pages in Code sessions, and use the built-in browser. Each feature adds entries to the perimeter firewall, the corporate control over what devices can reach.

**Search.** The built-in `websearch` server uses Brave, so the administrator allows `api.search.brave.com`. Users also want image search, which adds `imgs.search.brave.com`. Had the provider been Tavily or Exa, the host would be `api.tavily.com` or `api.exa.ai`, and for a `customUrl` it would be that URL's host.

**Sandbox web access.** The `allowedEgressHosts` key controls what the agent's web-fetch and shell tools can reach, but a host in that key stays unreachable if the firewall blocks it. The administrator therefore copies every host in the key to the firewall. The key here includes `$packageManagers`, and the in-app **Egress** section lists each host behind it. If public web pages are open to Web Fetch, the websites that Claude should open need firewall entries as well.

**Web Fetch in Code sessions.** Because `skipWebFetchPreflight` isn't `true`, Claude Code's Web Fetch performs its domain check, which requires `api.anthropic.com`.

**Built-in browser.** With `builtinBrowserEnabled` set to `true`, the browser's site safety check needs `releases.claude.com`.

The fixed additions for this setup are:

```text
api.search.brave.com
imgs.search.brave.com
api.anthropic.com
releases.claude.com
```

To these the administrator adds the `allowedEgressHosts` hosts and any websites that Claude should open. The hosts for the inference provider, updates, and telemetry are separate entries.